Anonymized click data is what Bing receives when a user clicks a URL associated with an image in Claude's image search results. It is sent in addition to the generic search request that Claude makes to Bing Image Search, the service powering those results. Like other data sent to Bing, the click data is subject to Microsoft's privacy policy.